On a build server for a library's catalog-description tool, a developer pastes a cURL example from the Claude Platform documentation. The example runs a command named `ant` in the middle of a header, yet this server was given a secret key and nobody has signed in on it.

That sample is written for CLI sign-in. Its header gets an access token by running the Claude CLI:

```
Authorization: Bearer $(ant auth print-credentials --access-token)
```

To use a Developer API key, the secret created in the Claude Console, set the `ANTHROPIC_API_KEY` environment variable to the key and rewrite the header:

```
Authorization: Bearer $ANTHROPIC_API_KEY
```

If the key is scoped to the organization rather than to one workspace, the Claude API request must also name a workspace in the `anthropic-workspace-id` header. cURL samples that send `x-api-key` need no such `Authorization` rewrite, since they already read the variable.